`metadata` on `$client->beta->vaults->create` lets a PHP application tie a Claude Managed Agents (beta) vault to a user record in its own system. A vault is a store of MCP (Model Context Protocol) server credentials. The argument is a PHP array, and an entry such as `'external_user_id' => 'usr_abc123'` records which user the vault belongs to. The returned object exposes the vault's ID as `id`, in the form "vlt_01ABC...".

```php
$vault = $client->beta->vaults->create(
    displayName: 'Alice',
    metadata: ['external_user_id' => 'usr_abc123'],
);
echo $vault->id . "\n"; // "vlt_01ABC..."
```